The meal-planning example in Claude Academy's course Claude with Google Cloud's Vertex AI is a worked case of prompt engineering. Its goal is a prompt that generates a one-day meal plan for an athlete based on physical characteristics and requirements. The first attempt is intentionally basic, with a short question followed by one line for each value in `prompt_inputs`:

```
What should this person eat?

- Height: {prompt_inputs["height"]}
- Weight: {prompt_inputs["weight"]}
- Goal: {prompt_inputs["goal"]}
- Dietary restrictions: {prompt_inputs["restrictions"]}
```